The confidentiality statement is one part of the title page generated by Step 2 of the clinical-trial-protocol Claude Code skill, from Anthropic's anthropics/healthcare repository. Claude is told to state that the protocol document is confidential. The example wording reads: "THIS PROTOCOL AND ALL OF THE INFORMATION RELATING TO IT ARE CONFIDENTIAL AND PROPRIETARY PROPERTY OF [SPONSOR NAME]." Claude is also told to adapt the statement depending on whether the trial is academic, NIH, or industry-sponsored.